The endpoint `GET /v1/files/{file_id}/content` belongs to the Files API and downloads the content of a file that Claude's code execution tool created there. The `{file_id}` segment identifies the file.

```text
GET /v1/files/{file_id}/content
```

A file reached through this endpoint persists until you delete it. Its lifetime is separate from that of container data, meaning the data held in the tool's server-side sandbox, which is retained for up to 30 days.